**We never stored any token counts from our Claude API calls. Does that mean the cost review has to wait until we have data?**

No, you can move forward now. Estimate spend from the request-building code: look at the size of the system prompt and tool schemas, how deep the loop runs, how long the responses are, and which model and effort level are set. At the same time, put "log `response.usage` on every request" on your list of changes. That logging counts as a free win in cost optimization, the category of changes that don't lower output quality. Once it is in place, a representative day of records can replace your code-based guesses about cache hit rate, the input/output split and thinking-token spend with measured values.